Someone who believes they were targeted by a scam involving Anthropic stock has several places to turn. Before any investment decision, Anthropic advises talking with a qualified financial advisor or attorney. Contacting local law enforcement or a securities regulator is also worth considering. In the United States specifically, investor alerts can be reviewed on Investor.gov, and suspected fraud can be reported to the Securities and Exchange Commission (SEC).